**Finishing a partly completed Linked billing unlink**

An unlink in Linked billing (Claude Platform OAuth, beta) can fail after ending some of a customer's connections and leaving others. The fix is one revocation request per `connection_id` that the app had saved before the failure. This works at any time and leaves alone any connection the customer has made since. The signal for this situation is a `503` from `POST /v1/user_profiles/{id}/unlink`. The status check, `GET /v1/user_profiles/{id}`, needs no such cleanup: retrying with backoff is the way to handle its `503`.